Pointing people to a Claude Code plugin's source code supports code access, issue reporting, community contributions, and transparency and trust. A plain URL string does the job, as shown below. The detailed alternative is an object with `type` (for example `"git"`), `url`, and `directory` (for example `"packages/plugin-name"`). Anthropic's plugin-dev manifest reference documents both shapes for the `repository` field in `plugin.json`.

```json
{
  "repository": "https://github.com/user/plugin-name"
}
```